A portfolio manager has just had a personal trade cleared and now has a follow-up question about what the firm's written rules say on a related point. He would rather not search a long internal manual or wait for someone in compliance to reply.

Anthropic's guide "The AI investment firm" says he can stay with the same assistant. The Claude assistant that relays trade pre-clearance decisions to employees can also answer questions about the firm's compliance manual, and it cites its sources when it does. The two jobs differ in who supplies the answer. For a trade request, the firm's pre-clearance system decides and Claude passes on the outcome and logs the exchange. For a policy question, Claude answers about the manual and gives citations.